**I assumed the tool runner in Claude's SDKs always adds Claude's reply and the tool output to the conversation. Is that right?**

Only when you leave its messages alone. The beta tool runner, which executes your tools and manages the request cycle with the Messages API, looks at its message history after each pass through your loop body.

With the history untouched, two outcomes are possible. A response containing tool calls leads the runner to append the assistant message plus the tool results and carry on. A response without tool calls ends the loop.

With the history modified by your code, the automatic append is skipped, and the runner works from your state exactly as you left it.